**Which models refuse a custom `top_p` on an older API version?**

On Claude API versions released before `2026-10-21`, a non-default `top_p` produces a 400 error for a specific set of models, and the same is true of `temperature` and `top_k`. That set consists of Claude 4.7 and later models plus one model that is named separately: Claude Mythos Preview. Keeping an earlier API version therefore does not let a developer tune these values on Claude Mythos Preview. Anthropic recommends omitting them and using the prompt.